**Why a Claude agent ignores or misuses its tools**

When an agent built on the Claude API misfires or fails to use a tool that it has been given, the most common cause is loose wording in the tool's definition. A tool is a developer function exposed to Claude, and the few sentences explaining it are what the decision to call it rests on. Specific wording says what the function does and what it returns, for example: "Look up a specific building code section by its identifier. Returns the full text of that code section." The field to check and tighten is the tool's `description`.